**Coming from other Rust crates, I fill in request structs field by field with literal syntax. How do I set optional stuff like a system prompt here?**

That habit won't carry over, since struct literals for the Anthropic Rust SDK's types don't compile. The SDK (in beta) gives every optional field a setter method carrying the field's own name, so the system prompt is set with `system`:

```rust
let params = MessageCreateParams::new(
    "claude-opus-5-6",
    [MessageParam::user("Summarize ownership in Rust.")],
    16000,
)
.system("Be brief.");
```

For types that have several required fields, start with `builder()`, supply the fields, and finish with `build()`.